Kofi works at an analytics vendor that is designing an add-on to MCP, one that needs a few extra metadata fields on each message. He has seen add-on keys starting with `io.modelcontextprotocol/` in captured traffic and is tempted to copy that style so his keys look standard.

The Model Context Protocol (MCP) specification 2026-07-28 separates the two cases. Official MCP extensions define their additional keys in `_meta`, the metadata field, under the `io.modelcontextprotocol/` prefix. Third-party extensions, such as Kofi's, use their own vendor prefix instead, for example `com.example/` in reverse DNS notation. The `io.modelcontextprotocol/` prefix is reserved for MCP use.

In both cases the keys are specified in the extension's documentation. Kofi therefore documents his keys alongside his extension, and he looks up the unfamiliar official keys in the documentation of the extension that defines them.